Order matters when demoting or removing the sole admin of a Claude Console organization through the Admin API. Promote a successor first with `POST /v1/organizations/users/{user_id}`, which changes a member's role, and only then change the old admin's role or call `DELETE /v1/organizations/users/{user_id}`. Both steps need a credential that can manage admins. Done the other way around, the request would leave nobody as admin, and it fails with a 400 carrying the code `cannot_remove_last_rbac_role`.